While scripting pull request reviews with Claude Code, Ibrahim writes `claude ultrareview --trust-workspace 1234`, and the run exits with code 1:

```text
Ultrareview did not start: `--trust-workspace` takes no value
```

The flag, which trusts the folder for one run, is a bare switch. The error appears when something other than a flag follows it, such as a PR number or `false`. No review starts.

The PR number or base branch belongs before the flag:

```bash
claude ultrareview 1234 --trust-workspace
```

For a folder he doesn't trust, Ibrahim shouldn't write `false` after the flag; he should leave the flag out entirely. Trusting a folder lets git and Claude Code run programs named in its git configuration and project settings. The flag is accepted from v2.1.309 on.